**Q: Bedrock, inference profile ARN, corporate proxy. Requests fail after updating Claude Code. Ideas?**

Effort is a likely cause. Claude Code 2.1.359 (January 5, 2027) changed effort to be on by default on Bedrock, Vertex AI and the Claude apps gateway. The change included model names that Claude Code doesn't recognize, such as newer models and inference profile ARNs, so your setup is covered.

For requests that then fail behind a proxy, the fix given with the release is this variable:

```
CLAUDE_CODE_MODEL_CAPABILITIES=-effort
```

Keep the minus sign before `effort`, because it is part of the value. The same fix applies if you see proxy failures on Vertex AI or the Claude apps gateway after the update.